The Magnitude-Conflict Convention is a rule followed by the estate-and-tax-brief skill in Anthropic's Claude for Financial Advisors plugin. It applies when two systems were pulled and they return the same household at figures apart by orders of magnitude. Claude is told to name the conflict and to exclude the outlier's figures from every table and every total, rather than quoting those figures as evidence.